When texts sent over iMessage aren't reaching a Claude Code assistant, or a user wonders who is able to reach them through that channel, both the channel setup and the access policy need a look. The same check serves someone asking how to set iMessage up in the first place. The iMessage plugin in Anthropic's claude-plugins-official GitHub repository (`imessage@claude-plugins-official`) covers these cases with one skill:

```
/imessage:configure
```